**Q: I saw "200% productivity gains" attached to Adalat AI and Claude Code. Did every engineering team there triple its output?**

No. Adalat AI reported a range of 50–200% with Claude Code. The figure of up to 200% belongs to the rapid prototyping team, which Anthropic's case study says moves at the pace of a team three times its size. The core platform and engineering teams, which maintain and actively develop the product running in 20% of all courts in India every day, see gains of around 50%. CTO Arghya Bhattacharya said: "For a philanthropy-funded nonprofit, that's an extraordinary multiplier on donor dollars." He noted that a nonprofit is constrained in how many engineers it can hire, so raising productivity per engineer is "a huge resource optimization."